"Find me papers about depression and the gut" was all Rafael, a psychiatry resident, could think to type, and he wanted a better request before starting his review. Claude Academy's example prompt for planning a literature review gives him a pattern to copy, with PubMed connected to Claude.

The example first states the topic: the gut-brain axis and its role in mood disorders, specifically depression and anxiety. It then lists what the researcher needs to understand: mechanisms linking microbiome changes to mood regulation, evidence for probiotic interventions in clinical trials, and the role of inflammation and neurotransmitter production. Next it asks Claude to search PubMed for the most relevant papers from the last 5 years and create a structured reading guide. Finally it requests a Word document with clear visual hierarchy, color-coding by study type, and space for notes.